**Worked example: a plugin that only the administrator can use**

An administrator at Acme maintains the `acme-internal` plugin marketplace, a git repository whose `marketplace.json` lists plugins for Claude Desktop on 3P. A new employee reports that the `expense-policy` plugin isn't on the **Plugins** page. On the administrator's laptop, the plugin works.

**Why the two devices disagree.** The administrator's laptop fetched the marketplace while running Claude Desktop 20.12914.0. A device that fetched with that version or an earlier one can still have the full copy of a file kept in Git Large File Storage (LFS). A plugin with LFS files can therefore work on such a device and fail for other users, which makes LFS a suspect.

**Checking the suspicion.** The administrator goes to the git host's website, opens the commit that the marketplace uses, and reads the `.gitattributes` files. One of them has a `filter=lfs` line that covers the plugin's `plugin.json`. This fits the report, because a plugin whose `plugin.json` is stored in LFS can be missing from the **Plugins** page.

**Repairing it.** The repository's owner deletes the `filter=lfs` lines, runs `git add --renormalize .` in a clone containing the full files, commits, and pushes. The command is required, since the placeholders would otherwise remain in the repository. The administrator then updates every pinned commit to the new one, including any `sha` for the plugin in `marketplace.json`.